**A long generation that never returns an answer in Java**

Asking the Claude API for a very long output in one non-streaming call can end in a failure or timeout before any response from Anthropic arrives. The connection sits idle during the wait, and there are networks that might cut idle connections after some period. Periodic keep-alive pings from the Anthropic Java SDK lessen the problem. The approach to consider for such work is streaming, and a large `maxTokens` value is best avoided without it.